**Q: How do I verify a figure from Prophecy DataGPT, and can I get the same process next month?**

Prophecy addresses both points in describing its Claude plugin. On verification, it says every answer from DataGPT comes with the workflow and the code behind it, so any number can be checked. On repetition, it says approved workflows can be rerun on new data the same way every time, or scheduled. The rerun claim is made about approved workflows, and Prophecy describes data teams and IT as the ones who review and approve the workflows that AI builds.